A fraud analyst doubts that twenty sample records can show anything useful about an automated reviewer. In her work, some cases are obvious, some only make sense when linked accounts are seen together, and some need a person.

The sample data for `CMA_with_mongodb_atlas.ipynb`, Anthropic's Claude Managed Agents cookbook on a fraud-review agent backed by MongoDB Atlas, was composed for variety. The 20 transactions in `seed_transactions.jsonl` fall into five lanes, or kinds of case:

- clean approve
- clear reject
- structuring
- high value
- fraud ring

The five lanes exist so that two of the notebook's retrieval patterns, hybrid retrieval and graph traversal, each have something genuine to surface. The file also includes borderline cases, which the agent should escalate rather than auto-decide. She can read the file in the `mongodb_on_cma/` directory of the claude-cookbooks example data.